Retiring an old machine identity is on the sprint board at a restaurant menu translator. One engineer wants to archive it outright, and another wants to select its replacement first. This identity is the operator service account of their OAuth app: the only account that can bill customers through Linked billing, the Claude API beta where customers pay through their own Claude organization.

Changing it does less damage. After a change, the new operator can still bill linked customers, unless operator-only authentication is turned off. Only customers whose own access tokens are in use must link again, and those billed solely as the operator need nothing.

An archive is heavier. Nothing can bill as the app until it has a new operator, and every customer must be unlinked in the Claude Console and then link again.